Auto memory can be off in a Claude Code session even though your settings ask for it. Starting with `--bare`, running in safe mode, or having `CLAUDE_CODE_DISABLE_AUTO_MEMORY` in the environment can each disable it for that session, because they rank above the settings key. The environment variable works both ways: for one session it wins whether the key says on or off. That key is `autoMemoryEnabled`, and giving it `true` is equivalent to not setting it.